**Is the `?->` in `$temporary->expiresAt?->format(DATE_ATOM)` necessary? A plain arrow would read cleaner to me.**

Keep it if any of your files can lack an expiry. With the Anthropic PHP SDK's `$client->files` used without a beta header (SDK 0.43.0 or later), a Claude Files API file that has no expiry carries an `expiresAt` property of `null`. PHP's null-safe operator `?->` skips the `format()` call in that case, so one line handles both kinds of file:

```php
echo $temporary->expiresAt?->format(DATE_ATOM), "\n";
```

Here `$temporary` is the object returned by `$client->files->upload()`. A file uploaded with `expiresInSeconds` prints its expiry time, and a file uploaded without it prints an empty line. Requests that send the old `files-api-2025-04-14` header get `expiresAt` back only when an expiry is set.